Reviewing a data processing agreement (DPA) with `/dpa-review` means applying the right half of a team's playbook, and that skill auto-detects which side of the agreement the user occupies. It draws on an earlier answer about the company's role: processor (customers' data, used for their purposes), controller (the company's own users and purposes), or both. That question is asked in the cold-start interview of the privacy-legal plugin in Anthropic's claude-for-legal repository.